**Making one subagent a project's default session agent**

To have Claude Code sessions in a project run as the same subagent without passing a flag each time, record the choice in the project's `.claude/settings.json`. You can still start a session as a different agent, because `--agent` on the command line wins when both are specified. The key to add is `agent`, shown here with `code-reviewer`:

```json
{
  "agent": "code-reviewer"
}
```